Marcus sells commercial cleaning contracts. He knows which clients are his best, would like more of the same kind, and starts most days unsure whom to phone. He also can't tell whether his marketing is paying off.

Three commands in the Claude for Small Business plugin cover these questions. Together, `/grow-pipeline` and `/call-list` find prospects that look like his best customers, write outreach in his voice, and tell him who to call today. The third, `/marketing-monday`, reports what's working, what customers are saying, and what competitors changed.

The outreach doesn't go out unseen. Workflows in the plugin start in approval mode, in which Claude drafts and stages the work and nothing sends until Marcus says so.